**Glossary for `ant beta:sessions connect`**

These terms come up when the `ant` CLI (1.32.0 or later) attaches to a Claude Managed Agents session.

**Terminal view.** The display you get without `--web`. It needs an interactive terminal, so scripts should call `ant beta:sessions:events stream` and `ant beta:sessions:events send` in its place.

**Browser viewer.** The Claude Console's session viewer, started with `--web`. Like the terminal view, it can send messages, interrupt the agent, and allow or deny tool calls.

**Local server.** The process on `127.0.0.1` that serves the browser viewer. It stays up until Ctrl+C and accepts no connections from other machines. The page talks only to the local `ant` process, which makes the API requests, so credentials stay inside the CLI.

**`--no-browser`.** A flag added to `--web` so that the URL is printed but no browser is launched.

**Primary thread.** In a multiagent session, the thread that includes the messages exchanged between the agent the session runs and the agents it delegates to. The terminal view follows this thread alone, whereas the browser viewer follows every thread.

**Allow tool call?** The prompt that replaces the terminal input line while a tool call waits for approval. A call waits under an `always_ask` policy, and also under `auto` when the server reaches no determination.

**`user.tool_confirmation`.** The event that carries your answer to that prompt, whether it is **Yes**, **No**, or **No, and tell the agent why**.

**`deny_message`.** The part of that event holding the reason you type after choosing **No, and tell the agent why**.